To reproduce a bug that a bakery chain reported in its shift-scheduling assistant, an on-call engineer opens a terminal, sets the chain's token and tries a call with the `ant` CLI. Her shell profile has exported `ANTHROPIC_API_KEY` for months.

The chain's token is an OAuth access token from Linked billing, in the Claude Platform OAuth beta, and it can bill only that chain. The `ant` CLI takes it from `ANTHROPIC_AUTH_TOKEN`. When `ANTHROPIC_API_KEY` is present too, though, the CLI sends the key and not the token. The Claude API then authenticates her test with the key, so the call isn't confined to the bakery chain. Before running the command, she removes the key:

```bash
unset ANTHROPIC_API_KEY
```

With the key gone, she sets `ANTHROPIC_AUTH_TOKEN` to the chain's token for that command.